A ferry operator's timetable assistant has two services that call Claude Opus 4.6 on Amazon Bedrock's `bedrock-runtime` endpoint. One uses the Anthropic Python SDK. The other calls `InvokeModel` through Boto3, the AWS SDK for Python. The on-call developer has a ticket that says to guard both against a new default API version.

Only the first service needs that work. The latest Anthropic SDK sends API version `2026-10-21` by default, which Claude models numbered 4.6 or lower don't support on Bedrock and which can produce a 400 error, so that service's SDK version should be pinned where it is installed.

The Boto3 service is outside the change. When `InvokeModel` is called through Boto3 or any other AWS SDK, the developer writes `anthropic_version` into the request body, and the Anthropic SDK's new default does not apply to those requests.